**Why a mid-session system prompt change is delayed**

If a custom system prompt or an append is edited partway through a TypeScript Claude Agent SDK session and nothing changes until the next compaction, the cause is `systemPrompt` recording. Version 0.3.267 made that recording the default for both custom prompts and appends. An app that needs the prompt rendered on each request opts out of the default with `snapshot: false`.